# Decision Guide: Choosing a Version Constraint for a Claude Code Plugin Dependency

A Claude Code plugin author who depends on another plugin, say `secrets-vault`, decides how tightly to restrict its version in `plugin.json`. Two questions shape the choice.

## Should users receive new releases of the dependency?

**Patches only.** Use a range like `~2.1.0`. For a git-backed dependency, Claude Code finds the highest `secrets-vault--v` tag satisfying the range on the repository that hosts the plugin. Users don't all end up on that tag: if the release doesn't support someone's Claude Code version, that user can receive an earlier release inside `~2.1.0`.

**No new releases.** Use an exact pin:

```json
{ "name": "secrets-vault", "version": "=2.1.0" }
```

With no other plugin constraining it, the dependency remains at `2.1.0`, and auto-update ignores newer versions while your plugin is installed.

**Any release.** A bare string such as `"secrets-vault"` accepts every version, so a release that renames an MCP tool you call breaks your plugin for everyone who updates.

## Will users turn your plugin on from claude.ai?

If so, Claude Code loads it as `<name>@synced`, without a marketplace. For that copy, a dependency entry that names a marketplace can be met in two ways, and your range is checked against a different version in each:

| What the user has | Version compared with your range |
| :- | :- |
| The dependency installed from the named marketplace, and enabled | The installed copy's version |
| A claude.ai plugin with the same name, enabled from their claude.ai account | That plugin's `version` |

In the second row, a plugin that states no `version` passes the check. Even `=2.1.0` accepts an unversioned claude.ai plugin of the matching name.